**Q: I'm new to making creator-style video ads with QuickDesign. When is Claude supposed to modify the uploaded photo instead of asking for a new one?**

The QuickDesign skill's avatar reference makes edit-style prompts, which ask `nano-banana-2` to alter the uploaded photo in place, the default for UGC (user-generated content) work. It lists four circumstances:

- The avatar is a real creator selfie or lifestyle photo.
- The setting doesn't change between that photo and the video segment.
- Only one local change is needed, such as a held product, a pose change or a state change.
- The user wants the output to look like a real social post rather than an AI-generated render.

Adding a sneaker to a creator's hand in the same room is a typical case.